**Strict templates in Agent Skills**

A strict template is the form of the template pattern that Agent Skills on Claude Platform use for firm output requirements, such as API responses or data formats. It opens with forceful wording and then gives the complete structure for Claude to follow:

````markdown
## Report structure

ALWAYS use this exact template structure:

```markdown
# [Analysis Title]

## Executive summary
[One-paragraph overview of key findings]

## Key findings
- Finding 1 with supporting data
- Finding 2 with supporting data
- Finding 3 with supporting data

## Recommendations
1. Specific actionable recommendation
2. Specific actionable recommendation
```
````